A beta value placed in the body of a request rather than in a header marks the one platform that handles the per-message effort opt-in differently. Per-message effort, in beta, changes Claude's effort level for later turns while the top-level value stays put. The relevant part of the JSON body looks like this:

```json
{
  "anthropic_beta": ["mid-conversation-output-config-2026-07-01"]
}
```

That form belongs to Amazon Bedrock (`bedrock-runtime`), the listing for Bedrock's InvokeModel API. Everywhere else, the string `mid-conversation-output-config-2026-07-01` travels as a beta header.